**Additional redirect referrer hosts**

**Additional redirect referrer hosts** is an OAuth field on a Claude Desktop managed MCP server set to **Bring your own client**. It covers identity providers that complete sign-in from a host other than the one in their authorization URL. The sign that it is needed is a rejected referrer host named in Claude Desktop's `main.log`. Enter that hostname in the field, and use spaces as the separator if there are several.